Kenji, a new account manager at a company that runs on Outlook, has a few minutes before his next meeting and wants Claude working with his sales tools. He isn't sure what to hook up first, and he doesn't see how Outlook fits in.

The setup uses connectors, which give Claude access to tools a team already uses so that it can search them and act in them. The recommended order for sales is calendar and email first, then the CRM. Because Kenji's team uses Outlook, he connects Microsoft 365, which covers both email and calendar. After that he adds the connector for his CRM. If he wants to see what else is available, he can browse all of Claude's sales connectors.